Bad actor mode in the Claude for Manufacturing plugin's breakdown-diagnosis skill ranks assets by both downtime minutes and failure frequency. It interprets high frequency with low minutes as chronic small stoppages. The skill says this is usually more fixable than the opposite pattern of rare catastrophic failures, and that it often comes down to a PM (preventive maintenance) interval, an adjustment, or a design issue that everyone has learned to live with. An asset high on both measures is, in the skill's words, "the genuine bad actor, and the easy decision."